# Checklist before shipping file input on Claude Managed Agents

Use these checks when an application is about to start passing files to agents. Code is for the Python SDK.

**☐ The team knows the feature is in beta.** Claude Managed Agents uses the beta header `managed-agents-2026-04-01`. Its status is beta on each supported platform, namely the Claude API, Amazon Bedrock, Claude Platform on AWS, and Claude Models on Google Cloud (Anthropic managed).

**☐ The file route matches the platform.** The usual route is an upload through the Files API followed by a mount in the session's sandbox. An application on Amazon Bedrock does not follow it, since Bedrock sessions receive files without the Files API.

**☐ Uploads have meaningful names.** A file resource can leave out `mount_path` (written `mountPath` in Java and PHP, `MountPath` in C# and Go). The uploaded file should still be named descriptively so that the agent can tell what it is. `quarterly_inventory.csv` does that and `export2.csv` does not.

**☐ There is a way to inspect what a session holds.** `GET /v1/sessions/{session_id}/resources` returns all resources on a session, and each entry includes an `id` and a `type`:

```python
listed = client.beta.sessions.resources.list(session.id)
for entry in listed.data:
    print(entry.id, entry.type)
```

For a quick look from a shell, run `ant beta:sessions:resources list`.

**☐ Retention behavior is understood.** A session is a stateful resource, and its transcript persists until you delete it. Claude Managed Agents is not eligible for zero data retention (ZDR), apart from self-hosted Managed Agents under Legacy ZDR.